Tomás keeps a log of his Claude Code sessions on a compiler project and wants each entry to record the effort level Claude was working at. So far he has typed it into his notes from memory, and he often gets it wrong.

Claude Code 2.1.133, released May 7, 2026, began passing the active effort level to hooks, the handlers Claude Code runs on events such as `PostToolUse`. A hook received it in two ways: the `effort.level` field of its JSON input, and the `$CLAUDE_EFFORT` environment variable. Commands that Claude runs through the Bash tool could read `$CLAUDE_EFFORT` too. A logging hook for Tomás needs only one shell line:

```bash
echo "effort: $CLAUDE_EFFORT" >> effort.log
```

A hook that already parses its JSON input can read `effort.level` instead.